**Q: Who deals with it when Claude Haiku 5.5 declines a request, my code or Anthropic's servers? And how would I even detect it?**

Your code deals with it. Claude Haiku 5.5 has safety classifiers that can decline a request, which is new relative to Claude Haiku 4.5. A declined request shows up on the Claude API response in the stop reason field:

```
stop_reason: "refusal"
```

Server-side fallback isn't available for Claude Haiku 5.5, so there is no server option to lean on when this happens. Add a check for that value in your client before you treat the response as a finished answer, and decide there what your application does next. While you're making this change, also remove any prompt instructions that ask the model to write its reasoning.